Some demands deserve a work-product record without needing a place in the counsel's tracked portfolio of matters. Anthropic's litigation-legal plugin, from the claude-for-legal repository, treats demand letters that are immaterial in this way: the record of the work is kept, but the letter is not portfolio-tracked alongside the entries in `matters/`. The only place such an immaterial demand appears is the plugin's `demand-letters/` folder.